**Q: I've worked with fund regulation for years, so let me check my reading. The Article classifications from Clarity AI's Claude plugin are modelled on a proposal, not on final law, correct?**

Correct. The Clarity AI plugin for Claude returns simulated Article classifications, and according to Clarity AI's listing they rest on two inputs. One is Clarity AI's regulatory disclosure data. The other is Clarity AI's proprietary modelling of the November 2025 proposal, which is the European Commission's proposed SFDR 2.0 framework. The listing positions the plugin for the period before final rules are published, so a result shows how an investment fund may be classified under the proposal as Clarity AI models it. It is not a classification under final rules.